Beekeepers dictate hive inspections into an app that has Claude file them through a logging tool. The developer reads raw streaming events from the Claude Messages API and needs a rule for turning scattered pieces into one record.

Streamed tool input is assembled in three steps, each tied to an event:

1. When `content_block_start` arrives with `type: "tool_use"`, create an empty string: `input_json = ""`.
2. Whenever a `content_block_delta` has `type: "input_json_delta"`, extend it: `input_json += event.delta.partial_json`.
3. When `content_block_stop` arrives, parse the string.

These steps are identical whether or not the tool sets `eager_input_streaming`, the field that streams input without server-side buffering or validation. Step three must be guarded against invalid JSON. Unvalidated fragments may not add up to a parseable value, and a response that stops at `max_tokens` can end partway through a parameter.